Claude's use of `wait` is conditional under async tools on the Claude Messages API. After a running result (a `tool_result` with `status: "running"`), Claude calls `wait` only when it has nothing else to do or say until a result arrives. If other work remains, it calls other tools instead. If it has something to tell the user, it may say it and end its turn with no tool call. Application code has to handle all three responses.